# Troubleshooting: member-added plugins and MCP servers in Claude Desktop on Claude for Government

**Symptom 1: A member added a plugin or a plugin marketplace although the switches are off.**

Check the member's Claude Desktop version. **Let members add plugin marketplaces** and **Let members add their own plugins** are switches on the Config page, and both default to off. They take effect only on Claude Desktop 1.37937.0 or later. A member on an earlier version can add marketplaces and plugins, so the fix is to bring that device up to 1.37937.0 or newer.

**Symptom 2: A member cannot add a local MCP server.**

A local MCP (Model Context Protocol) server is a program on the user's device that offers tools to Claude. End users add their own in Claude Desktop under **Settings**, then **Developer**, but only if an administrator allows it. The **Let members add their own connectors** switch on the Config page decides this, and it is off by default. Turn it on if members should have that ability.

**Symptom 3: A hook command or local MCP server acted outside the sandbox.**

This is how they are designed to run. Claude Desktop has a sandbox virtual machine for the shell commands and code that Claude runs in Chat and Cowork, and a separate sandbox for Code sessions. Neither contains hook commands or local MCP servers, which execute as programs under the user's own account. Take this into account before turning on **Let members add their own connectors**.